Having declared an agent and its environment in Terraform, an engineer at a solar-panel installer searches for one more block that would make the agent actually run and draft quotes. None turns up.

A run of an agent in Managed Agents on Claude Platform is a session, and sessions aren't resources in the Anthropic Terraform provider (`anthropics/anthropic`). The configuration instead outputs the values that a session needs, the agent's `id` and the `environment_id`, and the installer's application passes them to the SDK's method for creating a session whenever a quote request arrives.

The installer also wants a weekly summary of open quotes every Monday. For sessions that start on a schedule, the feature to use is a scheduled deployment.